**Agree on the token request before building clients**

Each mobile and desktop team at an online music school asks Dmitri, the backend engineer, for something slightly different when their app needs credentials to enter a video lesson. He wants to know what to settle first so that he isn't maintaining four variations.

For a Zoom Video SDK product on Android, iOS, macOS, and Unity, the Zoom plugin's guide "Native Video SDK Multi-Platform Delivery" puts this at step one of its recommended delivery model: standardize the backend token service contract. That contract is the agreement between the clients and the backend service that handles tokens, and the guide says it covers `sessionName`, `userName`, and role/claims.

The same guide, part of a partner-built Claude plugin in Anthropic's knowledge-work-plugins repository, warns that token claim changes can break only one platform. It also lists a shared auth/token contract spec among its deliverables, so Dmitri should write the agreement down for all four teams.